To hand Claude a file such as `q3-orders.csv`, a connector's tool states its type, size, checksum and address in a `complete` result, for example `"mimeType": "text/csv"`, `"size": 20971520`, a `digest` with `"algorithm": "sha-256"` and a `value`, a signed `url`, and `"credentials": "omit"`. The file name goes in `name`, with an extension and without any folder path, so `reports/q3-orders.csv` isn't valid. Claude may shorten or alter what you supply. Together these fields form a download target in the experimental MCP files extension, `io.modelcontextprotocol/files`.